**Shared platforms and full-stack context: the case of Datadog Agent Observability**

A silo, in software operations, is a tool or body of data that one group uses apart from everyone else. Datadog's stated approach in Datadog Agent Observability, its AI observability product on the Claude Marketplace, is to avoid creating one for AI. The company says the product keeps AI systems reliable "without adding another silo" because AI builders join the same platform that site reliability engineering (SRE) and DevOps teams already use.

Troubleshooting is one place where a shared platform shows. Datadog names four areas in which teams can pinpoint an issue: prompts, models, tool calls and downstream dependencies, which are the other systems an agent relies on. To support that search, Datadog Agent Observability correlates an agent's telemetry with four other sources of data. These are APM (application performance monitoring), logs, infrastructure and RUM (real user monitoring). Datadog describes the result as resolving issues with full-stack context.

Development work draws on production data as well. A trace records the steps an agent took, and the product generates evaluation datasets from production traces. Teams combine those datasets with structured experiments to build, validate and benchmark their prompts, models and configurations. By Datadog's account, working this way helps teams ship reliable AI agents faster.